**Q: If I write my own definition of success in my request, the Clinical Trial Forecast skill keeps my exact words. Have I got that right?**

A: Yes. In the Clinical Trial Forecast skill from Anthropic's anthropics/life-sciences repository, `simulation.success_definition` in the `project.json` configuration is the person's definition, verbatim, if `question.md` (the request file) gives one. Otherwise it is "the trial meets its primary endpoint(s) per the pre-specified analysis". The `simulation` field also holds `target_description`, a line giving the design, arms, N, primary endpoint and timepoint from the registry record. Its third part is `considerations`: 3-8 specific things the parameter sheet must weigh, such as a change of population or dose between phases, or a co-primary endpoint.